`data-system-document` is the Allotrope Simple Model (ASM) location for information about software used for acquisition, analysis or conversion. Under the rule in the Field Classification Guide, from the instrument-data-to-allotrope skill of Anthropic's bio-research plugin, any value describing software, file metadata or data provenance goes there. Its fields include `software-name`, `software-version`, `file-name`, `file-identifier` (the file path) and `ASM-converter-name`, whose example value in the guide is the allotropy version string "allotropy v0.1.55".